Since Tuesday's deploy, a fantasy-cycling league's chat bot has labeled every scoring run "failed," even though Claude's reply holds correct point totals. The deploy moved Claude's sandbox to a newer version, and the test suite, which replays old recorded responses, still passes.

The bot switched the Claude API's code execution tool from the legacy `code_execution_20250522` to `code_execution_20250825`. Python-only workflows need no changes for that upgrade, but response parsing can break. The bot's success check looks for `code_execution_result`, which the API no longer sends. A command's result now looks like this:

```json
{"type": "bash_code_execution_tool_result", "tool_use_id": "srvtoolu_xyz789", "content": {"type": "bash_code_execution_result", "stdout": "412", "stderr": "", "return_code": 0, "content": []}}
```

The fix is to match on `bash_code_execution_result`, handle the `text_editor_code_execution_*_result` types that file operations produce, and record new test responses from the current version.